**What happens between sending a request with a JSON schema and Claude starting to answer? I'm chasing milliseconds in a live chat widget.**

There is a compilation step. When a Claude API request uses JSON outputs, meaning that it carries a schema in `output_config.format`, the API compiles that schema before Claude runs. For a large schema, the compilation can add latency to the request.

Since the work happens ahead of Claude's response, include schema size among the things you examine when a structured request feels slow. A widget that only displays a name, an email address and a plan can send a schema with just those fields. Token counting works with structured outputs but doesn't compile the schema, so a token count won't show you this delay.